**Walkthrough: a two-turn exchange that prints thinking, in Rust**

Suppose a study tool asks Claude a puzzle, shows any thinking in the reply, and then asks a follow-up. With the Anthropic Rust SDK (beta; minor releases before 1.0 can break code), this takes three steps.

First, build the request. `MessageCreateParams::builder()` exposes one method per parameter, and omitting a required parameter stops the program from compiling. Optional settings go on the same chain: here a system prompt, adaptive thinking and an effort level.

```rust
let question = MessageParam::user("Why is 1 not a prime number?");
let params = MessageCreateParams::builder()
    .model(Model::ClaudeOpus5_6)
    .max_tokens(1024)
    .messages([question])
    .system("Be brief.")
    .thinking(ThinkingConfigAdaptive::new())
    .output_config(OutputConfig::new().effort(EffortLevel::High))
    .build();
let reply = client.messages().create(&params).await?;
```

Note the `&params`. Passing a reference keeps the parameters available for the second turn.

Second, read the reply. A reply is made of content blocks. Calling `reply.text()` yields its text, but the tool also wants thinking, so it matches on each block and ignores other kinds with a wildcard arm:

```rust
for block in &reply.content {
    match block {
        ContentBlock::Thinking(block) => println!("Thinking: {}", block.thinking),
        ContentBlock::Text(block) => println!("{}", block.text),
        _ => {}
    }
}
```

Third, extend the conversation. Both the reply and the new user turn are appended with `add_message`, in that order, and the result is sent again:

```rust
let params = params
    .add_message(reply)
    .add_message(MessageParam::user("Tell me more."));
let reply = client.messages().create(&params).await?;
```